`read:academy` is the scope that an Enterprise Admin API key must carry to read enrollments, meaning members' records in courses on Claude Academy, Anthropic's site of courses on using Claude. The organization's primary owner creates the key in claude.ai. The scope can't be added to a key that already exists, and the key reads only the organization in which it was created. The enrollments endpoint is open only to Claude Enterprise organizations without HIPAA readiness enabled.